A team lead who keeps improving a Claude Code plugin may want teammates to get each update and to install the plugin simply by naming it. The sharing method that provides both is listing the plugin in a marketplace you run yourself. The setup on the teammates' side is small: they add your marketplace once, install the plugin by name from it, and from then on your updates reach them.